**Sending Claude Desktop through a chosen corporate proxy**

Laptops at an engineering firm have inconsistent operating-system proxy settings, and the network administrator wants Claude Desktop's traffic to take one known route. The firm runs a third-party (3P) deployment.

Claude Desktop v1.44121.1 (2026-09-02) added two keys for this. `egressProxyUrl` routes the app's and the agent's traffic through a corporate HTTP proxy. `egressProxyPacUrl` points to a PAC file, which chooses the proxy per request. Either one replaces following the operating system's proxy settings, and on macOS and Windows, Cowork's workspace follows the pinned proxy too.

The administrator has to deliver the keys through device management or the local configuration file, since they are read from nowhere else. If both keys are set, the PAC file wins.